**Q: I'm writing an onboarding checklist for Claude Managed Agents. So far it says "send a prompt, read the reply." What's missing?**

Most of the setup is missing, because Claude Managed Agents (beta) follows five steps:

1. Create an agent, which defines the model, system prompt, tools, MCP servers and skills.
2. Create an environment, which says where the agent runs: a cloud sandbox or a self-hosted one.
3. Start a session that references both the agent and the environment.
4. Send user messages as events and stream the responses, which arrive through server-sent events (SSE).
5. Steer the running agent with more user events, or interrupt it to change direction.

Your current line covers only step four, and even there the reply is streamed while Claude runs tools.